**Known risks before launching a browser agent**

*Doing a pre-launch review of an agent built on Claude's browser use tool. What general weaknesses should be on the list, and is there existing advice to follow?*

List three that carry over from the computer use tool, Claude's tool for controlling a full desktop: latency, vision accuracy, and prompt injection. All of them apply to `browser_toolset_20260801` as well. On injection, remember that everything a live page supplies is untrusted input and that Claude's actions can have real effects.

The computer use guidance also applies to browser executors, the code that carries out Claude's browser calls. Draw on its advice for optimizing performance with prompting, for managing screenshot history, and for implementation best practices, which cover action delays, action validation, and logging.